Tomás works over SSH on a remote build machine and wants to try out his MCP (Model Context Protocol) server without a browser. Running `mcp-inspector` by itself keeps starting the browser-based client.

That is the default behavior of the MCP Inspector's launcher. The `mcp-inspector` binary chooses among three clients through a mode flag: `--web`, `--cli`, or `--tui`. When none is given, it uses `--web`. For the terminal user interface, Tomás passes `--tui`:

```bash
mcp-inspector --tui
```

For the command-line client he would pass `--cli` instead. He has to pick one per run. When he later tried `mcp-inspector --cli --tui`, hoping to get both, the launcher refused with this message:

```
Specify at most one of --web, --cli, or --tui.
```

Passing any two or all three of the mode flags fails the same way.